The Claude Team plan's pool of monthly Claude API credits follows the seat count. Each time credits are deposited, the amount is calculated from the seats on the plan at that time. A seat added to the plan therefore increases the credits for the next cycle, within the $500 cap that applies to the pooled monthly balance.